**Memo to a new budget owner: Claude Platform on AWS**

Hana, you asked how we pay for Claude Platform on AWS, the Claude API reached through our AWS account, and how you will hear about trouble.

There is no purchase order to raise in advance. Usage is expressed in Claude Consumption Units (CCUs), which are a unit of measure and not prepaid credits. We hold no CCU balance and have no CCU commitment. AWS Marketplace meters usage hourly, and the invoice arrives monthly in arrears on our AWS bill.

To bound the bill, someone with the Admin role sets monthly limits on the Claude Console **Spend limits** page. A limit requires at least one email recipient first. An address in **Email recipients** under **Organization limit** satisfies this for organization and workspace limits alike, while an address under **Workspace limits** is sufficient for a workspace limit. The Admin then clicks **Set limit** or **Adjust limit** beside **Monthly spend limit**, after picking the workspace from the dropdown menu if the limit is for a workspace.

Your inbox depends on where your address is listed:

- **Organization limit reached:** only the organization's **Email recipients** are told.
- **Tier cap reached** (the monthly cap that comes with our usage tier): those recipients are told, and so is the AWS Marketplace sign-up address.
- **Workspace limit reached:** the workspace's own **Email recipients** are told, or the organization's when the workspace has none. The sign-up address is told as well.

Being an admin does not subscribe you. Claude Platform on AWS has no role-based recipients such as "all admins", so ask for your address to be added by name.